**Q: I'm new to this. The agent needs to know things like the shopper's cart and the current time, which keep changing. Where does that information go in the commerce-agents reference agents?**

It goes in a context message. In the anthropics/commerce-agents reference agents, everything per request follows three steps. The role's `build_dynamic_context(...)` renders the material once per turn, `context_message(...)` wraps it as a system-role message, and the turn loop appends it to `messages` after the user's message. It stays there, so earlier context messages remain part of the conversation.

The time is deliberately coarse: the clock renders only to the hour (`context_clock`). On a model before 5.5 the arrangement differs, and the same text is sent as a second system block.